**Q: How much does compaction actually save on the Claude API? Wondering whether to enable it for all of our agents.**

Session length decides it. Compaction is the server-side edit that summarizes the conversation and continues from the summary, and it pays only in sessions long enough to need it. Anthropic measured two runs for the platform docs: compaction took roughly a third off the bill on the long run and saved nothing on the short one. Those results are directional, so check them against your own eval. Use compaction for agents whose loops run deep and accumulate bulky results, and leave it out for short sessions. Count the summarization call in your comparison, since it is billed like any other request.